An extraction pipeline that parses schema-shaped replies from the Claude Messages API should still check for a `stop_reason` of `refusal`, even with fallback models configured. Requests that rely on strict tool use or on structured outputs can end in a refusal without another model being tried. Setting `fallbacks` is therefore no guarantee of a further attempt on such requests. This is a known consideration of server-side fallback, the beta feature that reruns refused requests on a different model.